# Decision guide: Google Cloud keys in Claude Desktop on 3P

Claude Desktop on 3P (third-party) has separate managed-configuration keys for Vertex and for Claude Models on Google Cloud (Anthropic managed). The questions below lead to the keys for each.

**Does the organization use Claude Models on Google Cloud (Anthropic managed)?** Two string keys, both available since version 19.9903.0, describe that deployment:

| Key | Name in the app | Value |
| - | - | - |
| `inferenceAnthropicGoogleCloudProjectId` | Google Cloud project ID | The project subscribed to the service |
| `inferenceAnthropicGoogleCloudWorkspaceId` | Claude workspace ID | The workspace that usage is billed to |

The Claude Console lists the workspace ID under Settings > Workspaces.

**On Vertex, should the app use a service-account file?** If so, give the JSON file's full path to `inferenceVertexCredentialsFile` ("GCP credentials file path," a string, since version 1.2581.0). Without that key, the app relies on Application Default Credentials.

**Will Vertex users open Code sessions over SSH to Linux or macOS hosts?** There are three cases:

- The key is set and the file is inside the local home folder. Sessions use the file at the matching location under the user's home folder on the host.
- The key is set and the file is outside the local home folder. Sessions need a launcher.
- The key is unset. Sessions use the file left on the host by `gcloud auth application-default login`.

All three keys are labeled "Consent required." A bootstrap-delivered value needs the user's approval unless machine-scoped device management set the server's address, a default that `trustBootstrapDelivery` overrides.